Claude in Chrome, the Chrome extension for paid plan users, is not the right tool for every browser activity. Three kinds of task are better handled by the user. One-time tasks such as single clicks, simple copy-paste and quick edits are faster to do than to explain. Highly subjective decisions call for the user's nuanced judgment. Learning-by-doing tasks, such as exploring new tools or understanding workflows, also stay with the user.